**I'm new to Claude on Google Cloud (Anthropic managed). How is the URL for a workspace's rate limits put together? I only know the short `/v1/organizations/...` path.**

That short path is still there, at the end of a longer address. For the beta List Workspace Rate Limits endpoint of the Claude API, the URL on Google Cloud (Anthropic managed) is:

```
https://claude.googleapis.com/v1/projects/$ANTHROPIC_GOOGLE_CLOUD_PROJECT/locations/global/claudeOrganization/invoke/v1/organizations/workspaces/$WORKSPACE_ID/rate_limits
```

Reading left to right, the host is `claude.googleapis.com`, followed by a prefix holding your Google Cloud project, the location `global`, and `claudeOrganization/invoke`. After that comes the standard `/v1/organizations/workspaces/{workspace_id}/rate_limits` path. Note that `/v1/` appears twice, once in the prefix and once in the standard path, and both belong there.